**Q: Our static analysis reads docblock types. If Anthropic refines those in the PHP SDK, that has to wait for a major release, correct?**

It doesn't have to. The Anthropic PHP SDK follows SemVer (semantic versioning) conventions, in which breaking changes call for a new major version. However, the package treats improvements to its PHPDoc type definitions as non-breaking changes. PHPDoc types are the annotations written in PHP doc comments, and they are non-runtime: they describe the code without being part of its execution.

An improved PHPDoc type in `anthropic-ai/sdk` can therefore arrive without a major version bump. Since your tooling reads those annotations, rerun the analysis after you update the package, even when the major version number stays the same.